**Am I right that a Zoom Team Chat bot can send its 200 back before it has done the actual work for a webhook?**

Yes. The Team Chat samples reference in the partner-built Zoom plugin for Claude lists this as a common pattern across Zoom's sample chatbots and sums it up as "Respond immediately, process async." The handler sends the success response first, then starts the processing function without awaiting it:

```javascript
app.post('/webhook', (req, res) => {
  // Respond immediately
  res.status(200).json({ success: true });

  // Process asynchronously
  processWebhookAsync(req.body).catch(error => {
    console.error('Async processing error:', error);
  });
});
```

Because the response has already gone out when `processWebhookAsync(req.body)` runs, the attached `.catch` handles a failure by logging it with `console.error`.